**Which file runs the agent loop**

The loop in which the Claude SDK exchanges messages with Bedrock and generated code gets written to disk is run by a session manager 2000 lines long, named `claude_code.py`. Orchestration is a separate job that belongs to the entry point, `bedrock_entrypoint.py`. Both Python files sit at the top level of anthropics/riv2025-long-horizon-coding-agent-demo, the archived repository for an autonomous agent that builds web apps from GitHub issues.